**Bringing a server back has a side effect**

The support team at a software company wants its ticketing MCP server inside Claude for Outlook. Their admin, Viktor, sees what keeps it out: in the Enterprise Admin Console, a rule sets the server's ticket-deletion tool to "blocked". The Claude for Microsoft 365 add-in can't apply tool rules, so any rule removes the whole server from it. Deleting the rule looks like a quick fix.

Claude Desktop uses the same tool rules as the add-in. If Viktor removes the rule, the blocked tool can run in both Claude Desktop and the add-in, and in the add-in the member's approval is then the only check on it.

If ticket deletion must stay blocked, Viktor keeps the rule. The server then stays out of the add-in, and he tells the support team so.